Teachers using a slide-deck generator stare at a spinner while Claude fills in a create-deck tool call with twenty slides of text. The developer would like slides to appear in the preview while the call is still being written.

Fine-grained tool streaming fits that goal. Anthropic launched it in beta on June 11, 2025, as a feature that enabled Claude to stream tool use parameters without buffering or JSON validation. It was enabled with this beta header value:

```
fine-grained-tool-streaming-2025-05-14
```

Without buffering, the slide text could flow to the preview as it was produced. The other half of the description was the tradeoff: the streamed parameters skipped JSON validation. The deck generator needed its own check that the finished parameters parsed correctly before it saved the deck.